Each morning a legal operations manager, Sofia, opens the intake folder, looks for new research requests and starts a draft for each by hand. When she is out, the requests sit.

A scheduled task in Claude Cowork does this round for her. It relies on /research-memo, the custom skill her team saved from an earlier memo with its house format, citation style and jurisdictions. Sofia either opens **Scheduled** in the sidebar or asks Claude:

```
Set up a scheduled task for weekdays at 9am: check Research/Intake for new requests and run /research-memo on each one, saving the memo to a subfolder named for the question.
```

Every weekday at 9am, the task runs /research-memo on each new request in Research/Intake and saves the cited first-draft memo to a subfolder named for the question.